**Q: Hi! I'm using the Claude Code panel in VS Code with telemetry turned off. I signed in with a different account and now it won't let me continue a session I started under the old one. Any way to keep going?**

Yes: run `/fork`. It continues that session in a copy. The refusal itself is intended. Claude Code 2.1.359 (January 5, 2027) changed the VS Code panel so that, when telemetry or feature flags are off, it refuses to continue a session that belongs to another account. Your setup meets that condition, so `/fork` is the route, and you carry on the conversation in the copy it makes.